Archiving is not an option for a single memory, a resource attached to a session, a file or a skill in Managed Agents (beta) workflows. Removing any of those four means calling `delete`. A Memory Version can be neither archived nor deleted, and the method provided for it is `redact`. In the Go SDK that is `client.Beta.MemoryStores.MemoryVersions.Redact`, while a memory itself is removed with `client.Beta.MemoryStores.Memories.Delete`.